**I've written paging loops for plenty of list endpoints, and I see a `page` option on the MCP tunnel certificate list. Do I need the same loop here?**

You don't. List Tunnel Certificates, the Admin API beta endpoint at `GET /v1/organizations/tunnels/{tunnel_id}/certificates`, does have an optional string query parameter named `page`, which makes it look like any other paged list. However, an MCP tunnel has at most two active certificates, so this list is not paginated.

Before investing more in this call, consider that it is deprecated. It will be removed after a migration window, and `/v1/tunnels` on the Claude API is its replacement for new integrations.